# Timeline of a Recording Bot Built on the Zoom Meeting SDK for Linux

This sequence follows the `meeting-sdk/linux` skill of the partner-built Zoom plugin for Claude in anthropics/knowledge-work-plugins, which is the primary skill for a bot's join flow and raw recording control.

**Before the meeting.** If the bot must fetch an OBF or ZAK token (used for external meetings), schedule the meeting or enable account-side recording settings, the `zoom-rest-api` skill is chained in.

**At join time.** A `JoinParam` is given `userType = SDK_UT_WITHOUT_LOGIN`. Four fields of `join_param.param.withoutloginuserJoin` are set: `meetingNumber`, `userName`, `psw` for the meeting password, and `app_privilege_token` for the OBF token. The call itself must return `SDKERR_SUCCESS`:

```cpp
SDKError join_err = meeting_service->Join(join_param);
```

**On entering the meeting.** The SDK handles callbacks asynchronously through a GLib event loop, and recording begins inside the `MEETING_STATUS_INMEETING` callback. The bot first obtains the controller and fails if it is null:

```cpp
auto* record_ctrl = meeting_service->GetMeetingRecordingController();
```

It then confirms that `record_ctrl->CanStartRawRecording()` returns `SDKERR_SUCCESS`, and only afterward starts recording and checks that result too:

```cpp
SDKError record_err = record_ctrl->StartRawRecording();
```

**After recording starts.** With the start call successful, the bot subscribes to raw audio by passing a delegate object:

```cpp
GetAudioRawdataHelper()->subscribe(new MyAudioDelegate());
```

For the headless environments in which such bots run, the SDK's PulseAudio integration provides virtual audio devices.

**After the meeting ends.** A bot that has to retrieve Zoom cloud recordings needs the `zoom-webhooks` skill added to the chain.